Anthropic's July 2026 guide, "How Anthropic runs large-scale code migrations with Claude Code," says that a missing test suite doesn't block step 6, the step that matches the port's behavior to the original's. Its advice reads: "If you can't inherit a referee, have Claude build one." A referee here is a mechanical check such as a test suite or a diff. The original codebase is the ground truth either way.